**I'm new to the `ant` command line for the Claude API. What are my options for getting request data into a command, and how do I choose?**

You have three mechanisms, and the shape of your data decides among them.

- **Flags** suit scalar fields and short structured values, such as `--name "Research Agent"` or `--model '{id: claude-opus-5-6}'`.
- **A stdin document**, written in JSON or YAML, suits bodies that are nested or span many lines.
- **`@file` references**, which are paths prefixed with `@` such as `"@./scan.pdf"`, pull a file's contents into a string or binary field.

These can be combined in one `ant` command. For example, you can set the name with a flag while a stdin document uses an `@` reference to load a system prompt from disk.